**One of our tools can't do AWS request signing and has to use an API key. What must IAM allow on Claude Platform on AWS?**

Grant the principal `aws-external-anthropic:CallWithBearerToken`. It is an authentication-layer permission: it lets a principal authenticate through an API key, also called a bearer token, rather than through AWS SigV4.

That action doesn't map to any API route, so it is only part of the policy. Grant it alongside the route-mapped actions that the key holder should perform. For a tool that sends messages and counts tokens, the set is:

```text
CallWithBearerToken   (no route)
CreateInference       POST /v1/messages
CountTokens           POST /v1/messages/count_tokens
```

If the tool later needs another route, such as `GET /v1/models`, add that route's action, which is `ListModels`.